**Why sandbox code sees a placeholder where a key should be**

Sandbox code that reads a credential's environment variable and finds a placeholder is seeing intended behavior, since the real secret is held elsewhere. Use of that credential depends on its injection location, the hosts it allows, and the hosts the environment allows. A credential for an MCP server is handled differently: it is tied to that server's URL and does not enter the sandbox at all. Both types are vault secrets in the Claude Managed Agents beta.